An analyst who tracks marketing software is filling in a comparison table. For each vendor, one column lists the parts of the product and another lists what it was built on. He has reached the row for AirOps and needs both cells.

The product is AirOps Next, which comprises Quill, Playbooks and Inbox. AirOps built it on top of two things: Claude Managed Agents and the Claude Agent SDK. Both belong in the second cell, because AirOps named the two together in the description of its Code w/ Claude 2026 session, "How AirOps chases friction to build AI products with Claude."

If the analyst wants a note on why that foundation mattered, AirOps gave one in the same description. It said the two let it iterate fast enough to hit the enterprise quality bar for agents in content marketing.